**Q: Yesterday I spent an hour explaining my project's conventions to Claude Code. Today I opened a new session and it knew none of that. Is something broken?**

Nothing is broken. Claude Code sessions are independent. A new session begins with a fresh context window and doesn't include the conversation history of earlier sessions.

Two features carry knowledge from one session to the next. Auto memory lets Claude persist learnings, which it saves automatically as you work. CLAUDE.md is a markdown file where you write your own persistent instructions, so your conventions belong there. If what you want is yesterday's conversation itself, resume that session with `claude --continue` or `claude --resume` instead of starting a new one.